Priya builds an internal helpdesk assistant for a university IT team. At startup her app fetches the list of actions that a connected server offers and caches it. By afternoon the assistant sometimes tries an action that has vanished, or misses one that appeared after lunch.

Her server speaks the Model Context Protocol (MCP), and an MCP server's tools are not fixed. They may come and go with the server's state, its external dependencies, or the user's permissions. MCP notifications (protocol version 2026-07-28) exist for such dynamic environments. Priya's client sends a `subscriptions/listen` request with `"toolsListChanged": true` in its `notifications` filter. If the server declared `"listChanged": true` in its tools capability, it sends `notifications/tools/list_changed` when its tools change, and the client requests `tools/list` again. Delivery is best effort, so she keeps polling as well.